The sample rule named `gha-main` shows the fields of an Anthropic federation rule for GitHub Actions, the Workload Identity Federation resource that determines which runs can authenticate to the Claude API. It points to its issuer with `issuer_id` (`fdis_...`), targets a service account (`svac_...`), and sets a workspace (`wrkspc_...`), the OAuth scope `workspace:developer` and a token lifetime of 600 seconds.

```json
{
  "name": "gha-main",
  "issuer_id": "fdis_...",
  "match": {
    "subject_prefix": "repo:your-org/your-repo:ref:refs/heads/main",
    "audience": "https://api.anthropic.com",
    "claims": { "repository_owner": "your-org" }
  },
  "target": { "type": "service_account", "service_account_id": "svac_..." },
  "workspace_id": "wrkspc_...",
  "oauth_scope": "workspace:developer",
  "token_lifetime_seconds": 600
}
```